Priya, a product manager at a logistics firm, keeps hearing her engineers propose "splitting the assistant into several bots" and wants to know what that would mean in practice. Anthropic's article "Building multi-agent systems: When and how to use them" (January 23, 2026, covering Claude Platform and Claude Code) gives her the term and its definition. A multi-agent system is an architecture where multiple LLM (large language model) instances run with separate conversation contexts, coordinated through code. Each agent takes a distinct slice of the task. In Anthropic's example, a subagent researches while an orchestrator plans. The article lists three things this split provides: it protects context, it enables parallel work, and it allows specialization that a single agent can't sustain. Priya can ask her engineers which of the three they need.